Claude Opus 4.6 explores more at the start of a task than previous models did, and the effect is strongest at higher settings of the Claude API's `effort` parameter. The early work often helps the final result. It also means the model might collect extensive context or follow several research threads that nobody asked for. Prompts written to make older models more thorough should be tuned when moving to Claude Opus 4.6.